A maintainer of an open-source charting library, Tomás, already keeps his project's instructions for coding agents in a file named `AGENTS.md`. When he started using Claude Code, he assumed he would have to copy everything into a second file and keep the two in sync by hand.

That duplication isn't needed. Claude Code normally takes persistent project instructions from CLAUDE.md files, the markdown files a user writes to give Claude context across sessions. It can also read a repository's `AGENTS.md` files in place of CLAUDE.md. An existing `AGENTS.md` can therefore serve as the project instructions for Tomás's repository. Since every Claude Code session starts with a fresh context window, this lets the conventions he has already written down reach Claude in each new session without a rewrite.